Halfway through a task, a mobile developer notices that Claude cannot reach his issue tracker. He opens several configuration files one by one, trying to work out which external tool servers the session has and which one dropped.

Claude Desktop v1.40609.0 (2026-08-27) added a view for this in Code. MCP servers are the servers that connect a session to outside tools, and the view lists the ones the session has. In a local Code session he types:

```
/mcp
```

The list gathers servers from `.mcp.json`, `~/.claude.json`, plugins and his claude.ai connectors, each with live status. It also offers Connect, Reconnect and Re-authenticate actions, so he can find the tracker's server and act on it from the same place. The release described this view for local sessions.